A shell startup file that asks questions in non-interactive shells can break setup of a Claude Desktop SSH remote session. The user should stop files like `~/.zshenv` and `~/.bashrc` on the remote host from prompting in such shells. When no startup file prompts, the job passes to the host's administrator, who must allow SSH commands to receive input. The matching error code under **View details** is `[EXEC_NO_INPUT]`, and its message reads `Commands on <host> get no input`.